**`ANTHROPIC_API_KEY` and `ANTHROPIC_AUTH_TOKEN` as the place for external credentials**

`ANTHROPIC_API_KEY` and `ANTHROPIC_AUTH_TOKEN` are the environment variables to use when an Anthropic Java SDK credential is set outside your code. The alternative, setting `anthropic.apiKey` or `anthropic.authToken` as a system property with a `-D` flag, puts the secret on the command line, which other users of the same computer might be able to read. Precedence matters too: a system property wins over the environment variable for the same setting, so a leftover `anthropic.authToken` overrides `ANTHROPIC_AUTH_TOKEN`.